**My main agent hands ticket lookups to subagents, and those subagents call the MCP server. Is it enough for the authorization server to know the main agent? This is self-hosted Claude Managed Agents with grants.**

It isn't enough. With workload authorization grants (beta), where your server exchanges a signed JWT identifying an agent for an OAuth access token, the authorization server must allow the ID of the agent and also the ID of every subagent that calls the MCP server.

Those permissions are specific: ask for the IDs to be allowed for this particular MCP server and for the scope you plan to use, such as `tickets:read`. Collect the list of calling subagents first, then have all of the IDs allowed.